**How far one browser scroll moves**

Three scroll-wheel notches is the distance that the browser toolset's `scroll` action uses by default in the Claude platform's beta Messages API. A call can ask for anything from 1 to 10 notches instead. The field that sets this number is `scroll_amount`, which is optional. A single-notch scroll looks like this:

```json
{
  "scroll_direction": "up",
  "target": {"type": "coordinate", "x": 50, "y": 80},
  "scroll_amount": 1
}
```